The Activity Feed response on Claude Platform on AWS shows the state of the Compliance API. A list from `/v1/compliance/activities`, even an empty one, means that the Compliance API is on. A 400 error with the message `Compliance API is not enabled for this organization` means that it's off. In that case, turn on the **Compliance API** toggle in the Claude Console, wait about 1 minute, and send the Activity Feed request again.